**How to Set Up and Adjust the Corporate Legal Plugin**

The Corporate Legal plugin in the Claude marketplace has components for gathering context about a legal practice and for changing that setup later. These steps follow the behavior that the plugin's listing describes.

**1. Run the house interview.** The cold-start-interview component conducts a house cold-start interview built around a request list and a prior memo. The interview is modular: it identifies which practice areas apply, with options that include M&A (mergers and acquisitions), Board & Secretary, Public Company and Entity Management.

**2. Add context for a particular deal.** The same component accepts a flag for deal-specific context:

```
--new-deal
```

**3. Make single changes with customize.** When only one thing needs to change, re-running the whole cold-start interview is unnecessary. The customize component gives guided customization of the corporate practice profile. Risk posture, escalation contacts and active modules are among the settings that it can adjust.

**4. Know the trust level for bulk-review tools.** The ai-tool-handoff component detects when Luminance, Kira or a similar bulk-review tool is in use and hands high-volume clause extraction over to that tool. Its quality check (QA) of the tool's output follows a trust level set in a configuration under this directory:

```
~/.claude/plugins/config/
```